Marta, a technical writer, has sat in on a few Model Context Protocol (MCP) group calls and cannot tell whether she may suggest a topic or take part in a vote.

SEP-2149 (MCP Group Governance and Charter Template, Final, created 2025-01-15) defines four participation levels for MCP groups:

- **Observer:** anyone following the work, with read access, the option to attend meetings, and limited discussion participation.
- **Participant:** an active contributor to discussions who can propose agenda items and join async votes.
- **WG Member:** a sustained contributor with demonstrated expertise, counted for quorum in Working Groups only.
- **Lead/Facilitator:** the operational leader, who sets the agenda, facilitates and escalates.

As someone who mainly listens, Marta is an Observer. Contributing actively to the discussions is what describes a Participant, the level at which she can put items on the agenda and take part in async votes.